**Can Claude draw something in the middle of a chat answer, or is it text only?**

It can draw. When a visual answers your question more clearly than words would, Claude builds one as part of its chat response, shaped to what you asked. You might get a diagram that you click into while Claude explains, a chart that you filter as you ask follow-ups, or something that plays when the concept is a sound. The visual streams in alongside the text, and the conversation carries on afterward, so you can keep asking. These inline visuals are in beta on all plans, on claude.ai on the web and in the desktop apps, but not yet on mobile.